**Does the desktop app remember the permission mode I pick, or does it go by my settings files?**

Both play a part. The Claude desktop app reads the same settings files as the Claude Code CLI and applies `permissions.defaultMode` to new local sessions:

```json
{
  "permissions": {
    "defaultMode": "default"
  }
}
```

A mode you choose in the Code tab's mode selector during a local session is remembered per folder, and it outranks a `defaultMode` in the project's `.claude/` settings. Plan is the exception, lasting for that one session. Your remembered choice isn't guaranteed to win everywhere, though: a new local session can still start in a `defaultMode` from `~/.claude/settings.json` or managed settings. Look at the permission mode before sending your first message.